**Labeling an immediate outcome without declaring the wait tool**

A developer on the Claude Messages API may want to mark tool results as success or failure without using async tools. That works for every tool that the application runs: the call's first `tool_result` can state the outcome directly. The `wait` tool entry is required when `messages` contain a running result or a late result, and a call that ends with its first result has neither. The values to use are `status: "completed"` and `status: "failed"`.

```json
{ "type": "tool_result", "tool_use_id": "toolu_01", "status": "failed", "content": "The file was not found." }
```